The Transports WG (Working Group) owns transport wire formats and session mechanics in the Model Context Protocol (MCP), so both are out of scope for the MCP Agents Interest Group. The Agents Interest Group still lists the Transports WG as a related group. The reason is that task polling, multi-round-trip requests, stateless operation, and request association depend on transport and message-flow semantics.